Captions for a photo-printing shop's greeting cards come from Claude, and the Python code reads `.text` from every item in the reply. It assumes that a response holds nothing but words.

That assumption does not match what the Anthropic Python SDK returns. After `client.messages.create`, `response.content` is a list of content block objects, and they come in several kinds: `TextBlock`, `ThinkingBlock`, `ToolUseBlock` and others. Code has to look at a block's `.type` first and read `.text` only when the type is `"text"`.

```python
response = client.messages.create(
    model="claude-opus-5-6",
    max_tokens=16000,
    messages=[{"role": "user", "content": "Write a birthday card caption."}]
)
for block in response.content:
    if block.type == "text":
        print(block.text)
```

With the check in place, the card shop prints only text blocks and passes over any block of another kind, wherever it sits in the list.